**Code review: Claude API document assistant loses its prompt cache**

The change under review builds Claude API requests for Claude Opus 5.5. Prompt caching matches on prefixes, reusing the exact bytes up to a `cache_control` breakpoint, and two parts of the change work against that.

**Finding 1: the breakpoint covers the question.** One-off lookups are built like this:

```json
"messages": [{"role": "user", "content": [
  {"type": "text", "text": "<shared context>"},
  {"type": "text", "text": "<varying question>", "cache_control": {"type": "ephemeral"}}
]}]
```

All of these requests share the retrieved documents and differ only in what is asked. With the marker on the final block, every call stores a separate entry that nothing reads. Move the marker to the end of the shared part and leave the question unmarked, since it never repeats:

```json
"messages": [{"role": "user", "content": [
  {"type": "text", "text": "<shared context>", "cache_control": {"type": "ephemeral"}},
  {"type": "text", "text": "<varying question>"}
]}]
```

**Finding 2: the terse toggle rewrites top-level `system`.** In chat sessions, the toggle adds a sentence to the system prompt. That prompt renders before all messages, so the edit forces the whole cached history through again uncached. Claude Opus 5.5 accepts a `role: "system"` entry inside `messages`, called a mid-conversation system message, with no beta header. Keep `system` unchanged down to the byte and send the instruction after the history, which preserves the cached prefix:

```json
"system": [{"type": "text", "text": "<stable core>", "cache_control": {"type": "ephemeral"}}],
"messages": [
  ...history,
  {"role": "user", "content": "..."},
  {"role": "system", "content": "Terse mode enabled - keep responses under 40 words."}
]
```